`disableRemoteControl`, `enableArtifact`, `syncClaudeAiSkills`, `syncClaudeAiPlugins`, `crossSessionInbound` and `skillOverrides` are set in Claude Code's HIPAA settings example, `settings-hipaa.json` in the anthropics/claude-code repository, to switch features off. The features affected are Remote Control, artifact publishing, claude.ai skill and plugin sync, inbound messages from other sessions, and `/auto-mode-setup`. A separate key, `autoMode`, keeps the built-in auto mode rules in force.